**We mix several Claude models across services. Do I need to keep an allowlist of which ones emit OpenTelemetry spans?**

No allowlist is needed. OpenTelemetry API tracing, in which the Claude API sends spans for model requests and tool use to your observability platform, is available on every model. It covers both the Messages API and Managed Agents.

The same holds on each supported platform: the Claude API, Claude Platform on AWS, and Claude Models on Google Cloud (Anthropic managed). If one service's spans are missing, look at whether an enabled destination covers its workspace and whether its `traceparent` header has the sampled flag off.